**My understanding is that the AI Governance plugin's matter workspace won't clear conflicts for us or apply our retention schedule. Correct?**

Correct on both points. The matter-workspace skill in the ai-governance-legal plugin, part of Anthropic's claude-for-legal repository, lists both among the things it does not do. It runs no conflicts check, because conflicts are the practitioner's or firm's job; the intake interview for a new matter only captures what the user declares. It also does not enforce retention. Closing a matter archives it rather than deleting it, and retention policy is out of scope for the skill.